**Q: A colleague told me the Claude Compliance API's activity events are only for Claude Enterprise. True?**

Your colleague is mistaken. The activity events that the Claude Compliance API provides cover both Claude Enterprise and the Claude Platform. They include user logins, admin actions and configuration changes. Anthropic's May 21, 2026 announcement said that these events give security teams a unified view of how Claude is used across the organization. The mix-up may come from the API's other data type, conversation content (chats, uploaded files and projects), which Anthropic describes as coming from Claude Enterprise.